`response_inclusion` is an optional field with two possible values, `"full"` and `"excluded"`. In Claude Platform's beta Messages API (POST `/v1/messages`), two of the web tool versions accept it: the web search tool `web_search_20260318` and the web fetch tool `web_fetch_20260318`. The earlier versions, namely `web_search_20250305`, `web_search_20260209`, `web_fetch_20250910`, `web_fetch_20260209` and `web_fetch_20260309`, do not have the field.

```json
{
  "type": "web_fetch_20260318",
  "name": "web_fetch",
  "response_inclusion": "excluded"
}
```